**Q: Is undoing a bad edit to an agent's saved note a one-call thing, like `git revert`?**

It takes two calls. Memory stores in Claude Managed Agents (beta) don't offer a dedicated restore endpoint. Each change to a memory is saved as a memory version, a snapshot whose ID looks like `memver_...`. First fetch the version you want, then send its `content` to the update call, `POST /v1/memory_stores/{memory_store_id}/memories/{memory_id}`. In Python, where `version_id` is the snapshot's ID, `mem` is the live memory and `store` is its memory store:

```python
good = client.beta.memory_stores.memory_versions.retrieve(
    version_id,
    memory_store_id=store.id,
)
client.beta.memory_stores.memories.update(
    mem.id,
    memory_store_id=store.id,
    content=good.content,
)
```

This recipe is for a memory that still exists. If it has been deleted, write the content back with create instead.